"Deploy went green, closing the ticket," writes an engineer who looks after a landscaping company's quote-drafting agent. Her teammate asks what that green result proves, and for self-hosted Claude Managed Agents on Kubernetes it proves less than it seems to. Helm can report success while the old images go on running.

This happens when a values file copied over from the previous release still names the old images. Three keys can do that: `image.tag`, `image.reference` and `image.references`. Before running the upgrade to 0.20.0, she searches every copy, meaning `cma-server-values.yaml` and each sandbox values file such as `cma-values.yaml`, for those keys. Wherever one is set, it has to point to the new images, which are built and pushed from the new archive and tagged with that archive's release number.